**Only the per-edit check is running**

One explanation for seeing nothing from the security-guidance plugin in Claude Code except its per-edit pattern check is missing credentials. A session with no Anthropic authentication and no third-party provider configured cannot run the reviews that call a model, so the plugin skips its end-of-turn and commit reviews. Pattern matching after `Edit`, `Write` and `NotebookEdit` continues, since that layer involves no model call. The two layers that drop out in this situation are the plugin's model-backed reviews.